**I'm on a Team plan, my Mac and my Claude Code version both qualify, and `/mcp` still shows no `computer-use`. My teammates have it. What should I do next?**

Ask an Owner of your organization to confirm that you have access, then start a new Claude Code session and run `/mcp` again. If the `computer-use` server is still missing in that session, start another one and check once more. These steps apply to Team and Enterprise plans, where computer use (Claude opening apps and controlling your screen) is in public beta and an Owner must turn it on. Also verify that feature-flag fetching is on, that you're authenticated through claude.ai, and that the session is interactive, without the `-p` flag.